**Q: Are the SDK clients for Claude Models on Google Cloud (Anthropic managed) GA yet, and is it safe to bump to the newest major version?**

The clients for this platform, the Anthropic-operated Claude API reached through a Google Cloud project, are in beta. Use the latest release of whichever language SDK you work in.

Upgrading has one consequence to plan for. The newest major versions of the SDKs send API version `2026-10-21`, and that API version rejects some requests that older code sends. An application written against an earlier SDK major may therefore see certain requests refused after the bump. Review the migration guidance for API version `2026-10-21` and check your existing requests against it as part of the upgrade.